**When minor weaknesses add up**

Several weaknesses that are each minor can become serious once an attacker connects them into a single path. According to Anthropic's October 6, 2026 article, organizations in Project Glasswing, which put Claude Mythos models to work defending critical infrastructure, shared a common observation: existing security tools can spot an isolated vulnerability, while these linked paths are far harder to follow. The term for such a linked attack is an exploit chain.